Oleg is writing a Model Context Protocol (MCP) client for a customer-support tool. At the moment he hard-codes the names of the workflows each server offers, and the list goes stale whenever a server team adds one.

For servers that declare the MCP Skills extension (`io.modelcontextprotocol/skills`), the client can simply ask. A skill is a directory with a `SKILL.md` file and optional supporting files, and the `skills/list` request discovers the available ones:

```json
{
  "jsonrpc": "2.0",
  "id": 1,
  "method": "skills/list",
  "params": {}
}
```

The response's `result` holds a `skills` array with an entry per listed skill. This example uses protocol revision `2026-07-28` or later and leaves out `_meta` for brevity. Oleg's real requests cannot leave it out, because every request MUST include the required request metadata. His client sends `skills/list` only after seeing the extension declared in the server's `server/discover` capabilities.